`request blocked: no rule allows host` starts the body of a 403 that a Claude Code session can receive behind the self-hosted Agent Proxy. One cause is that no bundle applying to this session allows the host. Bundles hold the credentials and allowed domains for the sessions they apply to. If sessions should reach the host, allow it in a bundle, and also check where that bundle applies, since only bundles that apply to the session count.